Teaching assistants in Professor Adeyemi's course file grades through an MCP server from Claude Code. Her script rejects form answers that name the wrong course section, and she added a friendly sentence explaining the rejection. Nobody has ever seen that sentence.

Her script is an `ElicitationResult` hook, which Claude Code runs after a user responds to an elicitation, an MCP server's request for input. For this event Claude Code discards three fields from the hook's JSON output: `reason`, `systemMessage`, and `continue`. That holds whichever `action` the hook returns, be it `accept`, `decline`, or `cancel`, so moving the sentence from `reason` to `systemMessage` changes nothing. Writing it to stderr doesn't help either, because Claude Code doesn't show a declining hook's stderr to the user or the server.

The rejection itself still works through `"action": "decline"`. She will have to explain the rule to the assistants outside the hook.